Amara runs operations for a bike-share program. She has a spreadsheet export and a question in plain English, and she would rather not paste rows into a prompt or write the analysis herself.

The program `01_code_execution.py`, from the Building blocks code-along in Anthropic's `anthropics/cwc-workshops` repository, shows the pattern by combining code execution with the Files API. It uploads a CSV holding a week of stop events, mounts the file in Anthropic's sandbox, and asks a question in English. Claude writes the analysis code and Anthropic runs it. The file never passes through the prompt.

```bash
python 01_code_execution.py
```

Amara sees the code Claude wrote, marked `>>>`, then what it printed, a short answer, and a `container` id on the last line. Changing `QUESTION` asks something else about the same file. The Files API is in beta (`files-api-2025-04-14`).